A freight forwarding company runs an agent on Claude Managed Agents that summarizes shipping paperwork. Next month it starts receiving documents in Korean and German, and the engineer responsible has opened a ticket titled "enable foreign languages on the agent."

That ticket can be closed without enabling anything. Multilingual support, Claude's handling of input and output in languages beyond English, is always on in Managed Agents. It is available there for all models on the Claude API, Claude Platform on AWS, and Claude Models on Google Cloud (Anthropic managed).

The engineer's time is better spent on the instructions and inputs. Stating the input and output languages explicitly improves reliability, so the instructions should say that documents arrive in Korean or German and name the language for the summaries. Korean text should be submitted in its native script rather than transliterated, and the agent should be tested on real samples of both languages.